A design studio's founder, Mateo, is the Primary Owner of a Claude Team plan. He has been asking colleagues in the hallway how much they use Claude and keeping the answers in a notebook.

Claude already collects this in usage analytics, and Primary Owners and Owners on Team and Enterprise plans reach it through dedicated Analytics settings. Mateo clicks his initials in the lower left corner and selects Analytics from the menu. The Overview page covers the organization as a whole. The Chat, Claude Code, Claude Design and Cowork options each give analytics specific to that product, so he can look at one tool at a time. For the opinions he was gathering in person, the Surveys option lets him ask users directly about their experience with Claude.